`ant beta:dreams create` starts a dream, the Claude Managed Agents batch job that distills a memory store and past transcripts into a new store. The "Agents that remember" workshop runs it with `claude-opus-4-7`, two `--input` flags and `--instructions`. `$MEM` is the existing store, `$HIST1` to `$HIST3` are three seeded historical sessions, and `$SES_C` and `$SES_D` are the two sessions run with memory attached.

```bash
DREAM=$(ant beta:dreams create \
  --model claude-opus-4-7 \
  --input "{\"type\":\"memory_store\",\"memory_store_id\":\"$MEM\"}" \
  --input "{\"type\":\"sessions\",\"session_ids\":[\"$HIST1\",\"$HIST2\",\"$HIST3\",\"$SES_C\",\"$SES_D\"]}" \
  --instructions "I am attending CwC, and I want to remember what I've learned." \
  --format json | jq -r .id)
```